**Why a per-thread cost total for a run is incomplete**

A cost total built from the threads of a Claude Managed Agents workflow run (beta) doesn't include session runtime. It also adds together numbers that were each rounded on their own, one per thread. A workflow run executes an agent-written program whose agents work in session threads, and its usage can be measured by summing the token counts in each thread's `usage`. The two caveats apply when a developer sums the threads' `list_cost` values instead of those token counts.